**Q: Does the Claude API have some kind of handle for a document, so I can hand it over once and just point to it afterwards?**

Yes, that is the job of the Files API. You upload the file a single time and receive an ID. Each later Messages API request names that ID as `file_id` inside a content block, so the file itself doesn't have to be uploaded again for every call. In TypeScript, with `uploaded` as the object returned by `client.files.upload`, the reference looks like this:

```typescript
{ type: "document", source: { type: "file", file_id: uploaded.id } }
```

Check your platform before building on it. The Files API is not available on Amazon Bedrock or Google Vertex AI, so the upload-once pattern can't be used there.